Marcus owns one organization in his agency's Claude for Government deployment, a policy research team. He needs to manage his team's users and adjust its settings, and a colleague pointed him toward the tenant admin portal, which he cannot open.

He is looking in the wrong place. The tenant admin portal is meant for tenant administrators, the people who manage the agency's overall deployment across every organization, and only they can open it. Someone who manages a single organization uses the organization admin portal instead. That is where each organization's own owners manage that organization's users, seats, and settings, which covers what Marcus wants to do. The split is by scope: agency-wide matters belong to the tenant admin portal, and one organization's affairs belong to the organization admin portal.